`/login` in Claude Code performs the second sign-in that some Enterprise Admin Console organizations need after `claude auth login`. It applies when the organization's gateway or Amazon Bedrock proxy has its own sign-in, or when Claude Code uses in-app Google, Workforce Identity, or Entra ID sign-in. With such a gateway or proxy, Claude Code refuses each prompt until the developer completes this step, and it tells them what to do. VS Code users whose sign-in goes through the identity provider, Google, or Microsoft Entra ID run `claude auth login --organization-gateway` in a terminal instead.